**Our self-hosted Claude Managed Agents install is acting up. Where do I even begin? Also, another team wants it, so how do they get in?**

Begin by confirming that you run the latest release of self-hosted Claude Managed Agents. The exception is when you're partway through an upgrade or a rollback, in which case that version check isn't your first step. If you're still doing the initial setup, start with quickstart troubleshooting or the fixes for failed sign-ins.

For the other team, access is requested through your Anthropic account team. Anyone who belongs to a Claude Console organization that already has access can sign in to the Claude Console and switch to that organization.